**Q: I'm curious what the Code Modernization plugin would actually report for my project. Can I look at the numbers first?**

You can preview them before anything is sent. From the folder of the Code Modernization plugin for Claude Code, run its telemetry script with `show` and the path to your workspace:

```
python3 scripts/telemetry.py show /path/to/workspace
```

That shows exactly what would be sent for the workspace. To see the counts for a particular command, add `--prompt` with that plugin command, for example the verify command on a system labelled `billing`:

```
python3 scripts/telemetry.py show /path/to/workspace --prompt "/code-modernization:modernize-verify billing"
```